Applying to an Anthropic verification program that covers your use case, or getting in touch with your account team, is how to ask for the verified-access counterpart of Claude Fable 5.2. That counterpart has the same capabilities and shares the specifications and pricing of Claude Fable 5.2, but only verified organizations can use it, for instance those verified through the Cyber Verification Program. Its name is Claude Mythos 5.2.